TRY, the Norwegian advertising and marketing group, evaluated several AI solutions and selected Claude Enterprise. Anthropic's case study says TRY found Claude's responses more nuanced, creative and trustworthy for client-facing work than those of the other models it tested. Two further factors counted: enterprise-grade security for handling confidential client information, and adaptability across diverse use cases, which let Claude serve departments with different creative and strategic needs.